To keep what each error and each working session teaches, Twilio product director Michael Carpenter added two kinds of component to his Claude Code project. Custom skills record domain knowledge from every session, while hooks pick up new learnings any time an error happens. In his interview with Anthropic, Carpenter credited these pieces with making the system learn as it is used; the system is called the Feature Factory.